**Our product still runs on Claude Opus 4.6, and I'd heard that Enterprise Frontier Safeguards needs a version 5 model. Must we upgrade before offering it to customers?**

Not on the Claude API or Claude Models on Google Cloud (Anthropic managed), where Claude Opus 4.6 is a supported model. Enterprise Frontier Safeguards (EFS) for customer traffic lets the eligible customers of a company serving Claude have their safety data in a bucket that the company or the customer holds. On those two platforms it covers seven Opus versions: Claude Opus 5.6, Claude Opus 5.5, Claude Opus 5, Claude Opus 4.8, Claude Opus 4.7, Claude Opus 4.6 and Claude Opus 4.5. All seven are supported in beta through the Messages API, so your current model is covered there.